**Q: I built a tool loop on the Claude API a while ago, and as I remember it, tool calls are strictly synchronous. Still true?**

No, Claude Platform also supports async tools, meaning asynchronous tool calls. The basics of tool use come in three parts: the schema for defining a tool, the `tool_choice` options, and the handling of tool results. Async tools are documented in their own set of pages next to the tool use overview. Those pages cover making tool calls async, the async tool loop, handling async tool output safely, managing async tool calls, using async tools with other features, and async tool errors. Review them before you rework your existing loop.